# Worked Example: A Week of /ship on GitLab in VS Code

Dana uses Claude Code in VS Code on a gitlab.com project whose merge requests target `develop`. She relies on `/ship`, which opens a merge request, has Claude review it, and starts a watch (Claude's ongoing follow-up), and on `/steward`, which watches a request that is already open.

**Monday.** After `/ship origin/develop`, the message starts `/ship didn't commit or push anything`, the wording in VS Code and the Desktop app. Elsewhere it starts `/ship didn't commit or push by itself` or `Nothing pushed:`. The cause follows: `A permission rule or a hook in this session applies`. Her permission rule asks about `git push`; a shell-command hook from managed settings, an agent, or a skill could trigger the same words, and some hooks also block a watch. Claude offers to push after the review, so she accepts, opens the merge request, and types `/steward origin/develop`, keeping the base branch she named. Without the offer, she would have pushed herself.

**Wednesday.** With newer work and auto-merge on, `/ship` prints `may land merge request`. The request is already open and GitLab may merge it by itself. To keep it from merging without her work, she turns off auto-merge, commits, and pushes:

```
git push origin feature-login
```

For `may land pull request`, she would cancel auto-complete on Azure DevOps, or remove the pull request from the merge queue on bitbucket.org.

**Friday.** A teammate has added a project hook on shell commands. Dana's branch is already on the remote, and `/ship` goes to the review, commits nothing, and shows no `/ship didn't commit or push` message. In VS Code and the Desktop app, such a hook can cause this on GitLab, Bitbucket, or Azure DevOps. She pushes the branch herself, and `/steward` stays blocked until the hook is changed.